**The `pluginRedirects` managed setting**

`pluginRedirects` is a managed setting that Claude Code 2.1.352 added on December 17, 2026. It let an organization move its users from a plugin to a vetted copy of that plugin hosted in a marketplace the organization manages. The move kept two things from the original plugin: its enabled state and its non-secret options.